# Questions from a Team plan member about browsers in Claude Cowork

*Claude Cowork can browse with the built-in browser, which is part of the Claude Desktop app, or with Claude in Chrome, an extension that works in your own Chrome browser. These answers apply to Team and Enterprise plans.*

**My colleague's Cowork tasks open the built-in browser, while mine use Chrome. Why?**
The default depends on your history. If you already use Claude in Chrome, it stays your default for web tasks in Cowork. Someone who doesn't have the extension, or who is new to browser use in Cowork, gets the built-in browser once it's available to them.

**Can I switch?**
Yes, at any time:

1. Open the Claude Desktop app and go to **Settings > Cowork**.
2. Under **Preferred browser**, choose "Built-in browser" or "Chrome (Claude in Chrome)".

**Does the setting lock me in?**
It sets a default only. Claude uses the preferred browser for web tasks unless you ask it to use the other one.

**I see only one choice under Preferred browser. Who can fix that?**
Contact your admin. On Team and Enterprise plans, your organization's owner controls whether the built-in browser and Claude in Chrome are available. The same advice applies if you don't see the built-in browser at all.

**After switching to the built-in browser, will Claude have my saved logins?**
Only if you decide to import them. The built-in browser is separate from your own browser, and Claude doesn't see the logins saved there otherwise.